**I assumed Rystad's Ask Analytics connector for Claude only covered oil and gas. Am I wrong?**

That assumption is too narrow. Oil and gas is one of five areas in the Rystad Energy analytics library that the Ask Analytics connector opens to Claude. The others are power and renewables, supply chain, energy transition and macro. Across those areas, the library holds four kinds of material: research reports, market insights, data commentary and forecasts. A question about floating offshore wind therefore falls within the library's scope, just as one about Brent prices does.